**Effort levels and the output token limit on Claude Opus 5.6**

Effort and the output token limit are two request settings that the Claude Opus 5.6 migration checklist asks every developer to look at again. For effort, the advice is to test several levels. For the output token limit, the advice is to revisit the value you use. Neither step depends on the starting model, so a Messages API project upgrading from Claude Opus 5.5 or Claude Sonnet 5.6 does both, the same as one upgrading from Claude Opus 4.1.